# Version guide: auto mode and remote previews in Claude Desktop

Several Code tab behaviors in Claude Desktop depend on the app's version.

| Desktop version | What it enables |
| - | - |
| v4.23118.0 | Scripts run in SSH and WSL HTML previews in the Browser pane |
| v5.1231.0 | `disableRemotePreviewScripts` applies to the Browser pane |
| v6.28899.2 | Auto mode for Opus 4.6 and Sonnet 4.6 on third-party providers |
| v7.37095.0 | `disableRemotePreviewScripts` and `disableBrowserExternalNavigation` apply to the file pane |

**v4.23118.0.** Earlier versions never ran scripts in these previews. When the notice above a preview says that scripts don't run, update and reopen the file, restart Desktop if the notice stays, and ask your administrator if it still stays, since scripts may be off for the organization.

**v5.1231.0.** Setting the managed key `disableRemotePreviewScripts` to `true` blocks those scripts without affecting external browsing, though exported files still run scripts in a regular browser. On older versions, either update or also set `disableBrowserExternalNavigation` to `true`. That second key costs users access to external sites on every computer that receives it, and its effect on Cowork and chat should be checked beforehand.

**v6.28899.2.** Amazon Bedrock, Microsoft Foundry, and Google Cloud's Agent Platform (formerly Vertex AI) offer auto mode, the permission mode without routine prompts, for the same models as the Anthropic API. If **Auto** is grayed out with `Not available for the selected model` on Opus 4.6 or Sonnet 4.6, check the version and update.

**v7.37095.0.** Neither key reaches the file pane on earlier versions, so updating Desktop is the fix.